`budget-pacing` is one of the eleven skills in the PaidSync plugin, which connects Claude to a user's own ad accounts. It is used when someone asks if they will overspend the monthly budget or asks about pacing. It also handles questions on where to add or move budget, which channel is worth it, whether to scale, a spend cap or alert, and a promo budget.